**Q: I heard effort was an Opus-only thing. Can I use it with Haiku or Sonnet?**

Effort, the Claude Platform parameter that trades thoroughness against token use, covers far more than Opus. The supported models are:

- **Fable:** `claude-fable-5-2`, `claude-fable-5-1`, `claude-fable-5`
- **Mythos:** `claude-mythos-5-2`, `claude-mythos-5-1`, `claude-mythos-5`, `claude-mythos-preview`
- **Opus:** `claude-opus-5-6`, `claude-opus-5-5`, `claude-opus-5`, `claude-opus-4-8`, `claude-opus-4-7`, `claude-opus-4-6`, `claude-opus-4-5-20251101`
- **Sonnet:** `claude-sonnet-5-6`, `claude-sonnet-5-5`, `claude-sonnet-5`, `claude-sonnet-4-6`
- **Haiku:** `claude-haiku-5-5`

That gives you four Sonnet models and one Haiku model. Supporting the parameter doesn't mean supporting every level: Claude Sonnet 4.6, for example, accepts `max` but not `xhigh`.